**Sanity-check my math: 2 million input tokens and 1 million output tokens on Claude Opus 4.6, no caching. Also, what are the other rates?**

At base prices that run costs $35: $10 for input plus $25 for output. Claude Opus 4.6 is priced per million tokens (MTok):

| Item | Price |
| :-- | :-- |
| Input | $5 / MTok |
| Output | $25 / MTok |
| 5-minute cache write | $6.25 / MTok |
| 1-hour cache write | $10 / MTok |
| Cache read | $0.50 / MTok |

The three cache rows apply to prompt caching. Requests sent through the Batch API get 50% off both input and output, so the same job submitted as a batch would come to $17.50. These figures are specific to Claude Opus 4.6.